Vanta's internal Model Context Protocol (MCP) prototype instantly answers questions about failing controls and remediation steps, according to the company's Claude case study. The trust management company had deployed the prototype successfully for internal use. At the time of the case study, Vanta was developing a public MCP server intended to extend those capabilities.